**The `NonBeta` namespace alias (Anthropic C# SDK)**

`using NonBeta = Anthropic.Models.Messages;` is an alias that lets one C# file use both non-beta and beta types of the Anthropic SDK for the Claude API. The beta namespace is imported normally, and the non-beta namespace is reached only through the alias. After these two lines, a bare `MessageCreateParams` is the beta type and `NonBeta.MessageCreateParams` is the non-beta type. The alias is needed only when the file also uses non-beta types.

```csharp
using Anthropic.Models.Beta.Messages;
using NonBeta = Anthropic.Models.Messages;
// MessageCreateParams          -> beta
// NonBeta.MessageCreateParams  -> non-beta
```